Fine-tuning Claude for legal summarization, which means training the model on a custom dataset and is currently available only through Amazon Bedrock, follows four steps:

1. **Identify errors:** collect cases where Claude's summaries are inadequate.
2. **Curate a dataset:** compile those cases, pairing the original legal documents with corrected summaries.
3. **Perform fine-tuning:** retrain the model on the curated dataset to adjust its weights and parameters.
4. **Improve iteratively:** keep adding new examples where Claude has underperformed.